**Our team treats any stop reason other than `end_turn` or `tool_use` as a failure and starts over. Is that right for `pause_turn` on the Claude API?**

No, starting over throws away work that you can resume. With server tools such as web search, which Anthropic runs for you, the Claude API executes tool calls inside an agentic loop on the server side. When a turn runs long, the API might pause that loop and respond with `stop_reason` set to `pause_turn`.

The turn is unfinished rather than failed. Send a follow-up request that passes the paused response back as-is, with the same tools, and Claude continues its turn. Requests that enable Resumable Messages (beta) continue with a resumption token.